The `search-discovery` skill, part of the shopping agent in Anthropic's `anthropics/commerce-agents` repository, includes a rule for phrasing searches: "Word the query in the catalog's vocabulary and leave the customer's phrasing behind." The agent is therefore not to pass the customer's own wording along as the query. It restates the described need in the terms that the store's catalog uses.